The demonstration problem in the Claude Cookbook zoom tool notebook, which runs on claude-fable-5, asks whether Widget-A or Widget-E is higher at month 48, where the two chart lines sit roughly 8 pixels apart near a crossing. Without the tool, the model answered confidently and was wrong in 36 of 40 recorded attempts (90%). With the zoom tool, it zoomed in repeatedly with ever tighter crops and was correct in 40 of 40 attempts (100%). These were repeated runs of one problem, separate from the benchmark results.